**Review notes: proposal to move a support assistant to Claude Opus 5.6**

A team proposed changing its Claude API assistant to `claude-opus-5-6`. The reviewer left three comments.

**1. The request builder.** The proposal keeps the existing requests as they are. Today those requests force a tool call, prefill the response, and set sampling parameters. All three are among the settings that can produce a 400 error on Claude Opus 5.6. Before merging, check each one against "Request requirements" in the Opus 5.6 migration guide. To get a list of breakages without touching the code, give Claude this prompt:

```text
/claude-api list what breaks moving to claude-opus-5-6. Don’t edit code.
```

**2. The history cleanup step.** The assistant rewords old messages before each new call, and it also returns thinking blocks to the API. On Claude Opus 5.6, where adaptive thinking is always on, that combination is a risk: altering earlier turns can trigger a 400 when thinking blocks are sent back. Read up on preserved thinking, the name under which this behavior is explained, before keeping the cleanup step.

**3. The comparison with claude.ai.** One teammate wants the assistant's prompt compared with the instructions behind claude.ai, and planned to guess at them. Guessing is unnecessary. Anthropic makes available the system prompt that Claude Opus 5.6 uses on claude.ai and the Claude apps, and it can be found in the system prompts part of the Claude Platform release notes.